**Q: I have an environment set up through the Claude API and I'd like to see how backed up its work queue is. Is there an endpoint for that, or do I have to track it myself?**

There is one. The Get Queue Statistics endpoint, `GET /v1/environments/{environment_id}/work/stats`, reports statistics about the work queue of whichever environment you name in the path. It is in beta, and Anthropic's example requests send the beta header `anthropic-beta: managed-agents-2026-04-01`:

```bash
curl https://api.anthropic.com/v1/environments/$ENVIRONMENT_ID/work/stats \
    -H 'anthropic-version: 2026-10-21' \
    -H 'anthropic-beta: managed-agents-2026-04-01' \
    -H "Authorization: Bearer $ANTHROPIC_API_KEY"
```

The response includes figures such as `depth` (items waiting to be picked up) and `pending` (items polled but not yet acknowledged).